**Q: A friend told me to switch on web search before asking Claude to compare vacation spots. I can't find the switch. Where is it?**

That depends on which version of the Claude app you have. Where the toggle exists, it's called Web Search and sits in the chat bar. Turn it on before you start a research task such as comparing travel destinations. The new Claude experience has no web search toggle at all. There, Claude searches the web when it helps, so you have nothing to switch on. If you're on the new experience, skip your friend's step and send your request with the destinations and travel dates.